**Q: Our Claude Messages API calls started failing with a 402 and `linked_organization_billing_unavailable`. Did we break something in our request?**

The cause is on the billed organization's side. On `POST /v1/messages`, `linked_organization_billing_unavailable` (HTTP 402) means Anthropic cannot currently bill the organization that is linked to the request's user profile, and the reason lies with that linked organization's own account. The user profile is the party a request is attributed to, which you name in the `anthropic-user-profile-id` header when acting for someone other than your own organization.

The response does not tell you what the reason is, so your code cannot extract a cause from it. You can recognize the condition by reading `error.details.error_code` in the response body.